To find out which members a subclass has overridden, code in Anthropic's Python SDK tags the base implementations, using a private attribute or a small decorator, and filters on the tag rather than handing the subclass to `super().__init__()`. Before copying defensively, a contributor checks whether the copy is needed; it survives only with a nameable mutation to prevent and a test pinning it. Since callers trust that parameters work, one with no effect on a path stays unexposed on that path. All three points come from the design mistakes in anthropics/anthropic-sdk-python's CLAUDE.md.